**Q: My `tunnel-client` log shows `relay authenticated` with all my routes. Can I tell the team our Claude Enterprise MCP tunnel is working?**

Not yet. That line shows that Anthropic accepted the connect token. Only a tool call through the tunnel proves that the domain and the certificate are correct.

Once an Owner has added the connector, have a member click **Connect** in their claude.ai connector settings, sign in, and ask Claude to use one of its tools. On Docker Compose, run this within 2 minutes of the call:

```bash
docker compose logs --since 2m mcp-proxy | grep "request completed"
```

Find the line with the connector's hostname in `request_host`. A `status` of `200` or `202` at the time of the request means the tunnel works.